A large block of added code is usually safe in a generated file of the Anthropic Rust SDK, while even a small change to a method's parameters or request building will likely conflict at the next spec change. The difference is whether the contributor adds lines or alters ones the generator writes. Hand edits are not wiped out, because regenerated output is merged with them. If a codegen push does conflict, code that the generator deleted stays deleted. This guidance is part of CLAUDE.md in anthropics/anthropic-sdk-rust.